**Can one Claude Code slash command behave differently depending on the situation it finds?**

Yes. The `advanced-workflows.md` reference of the command-development skill, in the plugin-dev plugin of Anthropic's `claude-plugins-official` repository, calls this conditional workflow branching: a command adapts based on conditions. Its example is a deploy command that takes an environment as its argument, runs pre-flight checks with inline Bash on the current branch, the working-tree status and the tests, and finishes by asking "Ready to deploy? (yes/no)". An excerpt:

```markdown
---
description: Smart deployment workflow
argument-hint: [environment]
allowed-tools: Bash(git:*), Bash(npm:*), Read
---

# Deploy to $1

## Pre-flight Checks

Branch: !`git branch --show-current`
Status: !`git status --short`

2. Tests:
   !`npm test`
```